Dana maintains the back-office assistant for a chain of bicycle shops and wants to know where the things it remembers get filed. Her assistant is built on the reference merchant agent in Anthropic's anthropics/commerce-agents repository, the agent that works with an operator inside their back office.

In that agent, memory is keyed by `merchant_id`. The key comes from `memory_subject` in `merchant_agent/executor.py`; the `merchant_agent/` prefix stands for `merchant-agent/core/merchant_agent/` in the repository, so the full path is `merchant-agent/core/merchant_agent/executor.py`. The subject of the memory is the operator's own business. When Dana traces a remembered fact back to its owner, `memory_subject` is the code to read and `merchant_id` is the value to look for.